Tomasz is writing a small script to pull his organization's Claude API spending into a weekly email. He plans to paste whichever credential it needs at the top of the file and push everything to the team repository.

The Claude Usage & Cost Admin API requires an Admin API key. Tomasz gets one from the Claude Console, and he can recognize it by its format, `sk-ant-admin...`. His plan for storing it should change, though. The key belongs in an environment variable, it should be rotated regularly, and it should never be committed to version control.

In Python, the script reads the key at run time, so that the repository holds only the variable's name:

```python
import os

api_key = os.getenv("ANTHROPIC_ADMIN_API_KEY")
```

When Tomasz rotates the key, he updates the environment variable and the code stays the same.